An MCP tunnel in Claude Enterprise is the tunnel to set up when you want to use private Model Context Protocol (MCP) servers from claude.ai. It is separate from an MCP tunnel on Claude Platform (research preview), which connects a workspace to those servers. The Claude Enterprise tunnel has its own network requirements and its own security model.